`xhigh` and `max` sit at the top of the effort parameter's range on Claude Opus 4.8, where effort trades intelligence against token spend. They have different purposes. `xhigh`, meaning extra high, is the best setting for most coding and agentic use cases. `max` can bring performance gains in some use cases and is worth testing on intelligence-demanding tasks. Its added token usage might yield diminishing returns, however, and it is sometimes prone to overthinking.